`text_editor_20250124` is the older version of Claude's Text Editor Tool, the built-in tool for viewing and editing files, and it is meant for Claude models earlier than Claude 4. It differs from the newer `text_editor_20250728` in two ways. Its tool name is `str_replace_editor` rather than `str_replace_based_edit_tool`, and it has an additional command, `undo_edit`, alongside `view`, `str_replace`, `create` and `insert`.